**What your application receives when Claude attaches a PDF**

Imagine Claude needs to put `/home/user/uploads/summary.pdf` into the file input tagged `ref_12` on tab `tab-2`. The location goes in the `paths` array, the element in a `target` of type `ref`, and the tab in `tab_id`. With the Claude API's `browser_toolset_20260801`, the request reaches you as a call to the `file_upload` member, which must first be enabled in `configs`:

```json
{"type": "tool_use", "id": "toolu_...", "name": "file_upload", "toolset_name": "browser", "input": {"target": {"type": "ref", "ref": "ref_12"}, "paths": ["/home/user/uploads/summary.pdf"], "tab_id": "tab-2"}}
```